A software engineer joins a laboratory instruments team and inherits twenty years of scientific code written by people who have since left. He has to find his way around it, extend it and review teammates' changes.

Anthropic presents Claude Code, its coding tool, for this kind of legacy code modernization in life sciences. Anthropic says Claude helps engineers navigate legacy scientific codebases, which is the engineer's first problem. It also says Claude helps write robust code for GxP-regulated environments (GxP refers to "good practice" rules for regulated work) and catch compliance issues in pull request (PR) reviews before they ship. Beyond modernization, Anthropic says Claude Code accelerates bioinformatics pipelines, validates scientific software under GxP requirements and turns computational biology challenges into working code in minutes.